**Q: If I run Claude Code in auto mode and also turn on `permissions.denyInsteadOfPrompting`, the calls that still need a prompt get approved automatically, right?**

No, they get denied. When Claude Code's `permissions.denyInsteadOfPrompting` setting is paired with auto mode, any call that would still need a permission prompt is denied. A permission prompt is where Claude Code would normally pause for your approval of a tool call. With the setting at true, Claude Code doesn't wait there for you: it denies the call and the turn goes on. So in an unattended auto mode session with this setting on, a call that still requires your approval does not run.